**Why Claude Desktop on 3P won't save an uploaded plugin**

If a plugin's `plugin.json` names a file as something for Claude Code to load, such as hooks, and the security scan doesn't read that file, Claude Desktop on third-party (3P) refuses the upload. A `.git` folder, a `.zip` nested in the upload, or an unknown kind of file that isn't UTF-8 text leads to the same refusal. The rules hold in Claude Desktop 20.10192.0 or later whenever an administrator has turned on skill scanning, which examines users' skills and uploaded plugins for signs that they are malicious.